**An unsupported `cad_backend` value**

`cad_backend` names the CAD backend in the header of a variant manifest, and the claude-for-manufacturing plugin's variant manifest contract allows `fusion` or `none` as its enum values. An older manifest may hold something else. In that situation the `trade-study-report` skill degrades: it reads the rows as given, and it says that the named backend is not one the plugin supports, so its document references cannot be reopened.